A regional sales manager needs a calculator for quoting deals. She suspects someone in another office has already built one with Claude, but she has no way to look.

The Explore page in the Claude apps, which Anthropic announced on December 9, 2026, is the place to check. It lets people find artifacts that coworkers have shared there. An artifact is something made by describing it to Claude, such as a dashboard or a pricing calculator. If the manager finds a suitable one on Explore, she has two choices: use it as it is, or make her own version instead of starting from scratch.

Explore launched in beta on web and desktop. On Team and Enterprise plans she selects Explore in the sidebar to reach her company's page. On Enterprise the page is off by default, so an owner has to turn it on first.